**So here's a strange one. Claude requests on Claude Models on Google Cloud (Google managed) work for all our end customers except one. Same code, same project, and the ID looks fine. Where do I look?**

Check whether that end customer's user profile has an open restriction or ban. When it does, Claude Models on Google Cloud (Google managed) can refuse requests that carry that profile's ID. Amazon Bedrock can do the same, so sending the customer's traffic there with the same ID may meet the same refusal.

If you create your user profiles in an organization on Claude Platform on AWS instead of the Claude API, keep in mind that user profiles there don't always report restrictions or bans.